**Matching tool queries by exact words or by meaning in an MCP host**

When the model's query uses a synonym for the words in a tool's description, a Model Context Protocol (MCP) host benefits from matching on meaning. Vector-similarity retrieval over tool descriptions does that better, and it is known as the embedding-based strategy. When tools already carry descriptive names and descriptions, plain matching with BM25 or regex works well and stays simple; this is the keyword-based strategy. Either one can power the `search_tools` meta-tool in progressive discovery, where definitions are loaded only as needed.